A software architect is planning several AI features and can't decide whether one model should serve all of them or whether different jobs call for different models. He wants to see how a shipped product divided the work.

Tines, a workflow orchestration and automation platform for security and IT teams, integrated Claude into three features, according to Anthropic's case study. Automatic Transform Mode is powered by Claude Haiku and performs complex data transformations without code. Workbench, a universal AI copilot in a secure chat environment, is driven by Claude Sonnet. Agents also runs on Claude Sonnet and enables fully or partially agentic workflows with reasoning and tool use. So Tines uses Haiku for one feature and Sonnet for the other two. It accesses Claude through Amazon Bedrock.